Diego, a contractor building an internal dashboard for a publishing house, copied a team ID from an old spreadsheet. His request to the Claude API came back with a 404, and he wants to know what went wrong.

The Claude API's beta RBAC Groups endpoints define an error for this case: `rbac_group_not_found`, with HTTP status 404. It means the RBAC Group is not one of the organization's groups. The error's `details` field holds a `BetaRBACGroupNotFoundErrorDetails` object, which contains one field repeating the code:

```
error_code: "rbac_group_not_found"
```

Diego can have his dashboard check for that code and treat it as an ID that the organization does not have. To find a valid ID, he can list the RBAC Groups in the Claude Enterprise tenant with `GET /v1/organizations/rbac_groups`.